Kenji administers software for a large shipping company that has Claude on the Enterprise plan. He keeps a calendar of changes that employees will notice, and he needs to know whether the shared brainstorming board will appear without any action from him, and when.

The board is Claude Whiteboards, where a team brainstorms with Claude. Anthropic's general availability announcement said that on Enterprise plans it would turn on by default on January 6. Two conditions were attached: the organization must be eligible, and it must not have chosen a setting.

For Kenji, the calendar entry depends on both. If his company is eligible and has made no choice, January 6 is the announced date. If it has already chosen a setting, it falls outside the group that the default change covers. Team plans differ, since the feature is on by default there.